Ravi is a freelance consultant who handles customer texting for two different restaurants, each with its own account. He wants to use Claude for one of them and asks whether connecting it would also open up the other.

Both restaurants use Sent, a service for SMS, WhatsApp and RCS messages. The listing for the Sent connector in the Claude marketplace states: "Claude can access only the Sent organization and Sender Profile you authorize." A Sender Profile is a profile belonging to an organization in Sent, with its own channel readiness. If Ravi authorizes the first restaurant's organization and profile, Claude's access covers those, and the second restaurant's organization stays out of reach because he has not authorized it.